**The `onEngagementContextChange` listener**

`onEngagementContextChange` is one of two events handled in the Contact Center web example of the partner-built Zoom plugin for Claude (anthropics/knowledge-work-plugins). The listener is registered with `zoomSdk.addEventListener`. It copies the engagement ID from the event into `currentEngagementId`, the variable for the active engagement. If there is an ID, it calls `ensureState`, which creates a default state entry when none exists, and it finishes by calling `render` for that engagement.

```javascript
zoomSdk.addEventListener("onEngagementContextChange", (evt) => {
  currentEngagementId = evt?.engagementContext?.engagementId || "";
  if (currentEngagementId) ensureState(currentEngagementId);
  render(currentEngagementId);
});
```